Anika, a QA engineer at a travel startup, needs a realistic fixture for her unit tests. She wants to mock a successful lookup of a Slack channel attachment without inventing field names.

The call she is mocking is Get Bundle Target, a beta Claude Tag endpoint of the Claude API at `GET /v1/organizations/claude_tag/bundles/{bundle_id}/targets/{target_id}`. It returns one Bundle Target, a Bundle attached to one Slack channel or workspace. An example 200 response for a channel target is:

```json
{
  "id": "id",
  "created_at": "2019-12-27T18:11:19.117Z",
  "slack_channel_id": "slack_channel_id",
  "type": "slack_channel"
}
```

The example has four fields: `id`, the `created_at` timestamp, `slack_channel_id`, and `type` set to `"slack_channel"`. This fixture covers only the channel case. The endpoint can also return a `BetaClaudeTagSlackWorkspaceBundleTarget`, so her tests need to account for that variant too.